**Q: I set my project and workspace for Claude Models on Google Cloud (Anthropic managed), but the `ant` CLI doesn't seem to be using them. What could be getting in the way, and how do I check?**

Another credential may be winning. An API key, an authentication token, a configuration profile, or Anthropic's federation variables can each take precedence over the Google Cloud settings, so leave competing settings unset before you run a command.

To confirm, run:

```bash
ant auth status
```

Look for the `Google Cloud` row and check that it's marked `(active)`. If you supplied the IDs with the `--google-cloud-project` and `--google-cloud-workspace-id` flags instead of environment variables, pass those same flags to `ant auth status`.